**Testing that user mods are really blocked**

After deploying a Claude Code policy against user-installed mods, an administrator can test it by deliberately loading one, since `--plugin-dir` loads a mod (a plugin that executes code in Claude Code) from a directory:

```
claude --plugin-dir ./first-mod
```

Two signs show success: none of that mod's hooks fire, and the transcript and debug log carry a message from the built-in guard. The message identifies the refused mod along with the managed settings option responsible, `allowManagedModsOnly`.